**One conversation, step by step: a long data export**

Follow a single exchange on the Claude Messages API in which a user asks for a warehouse export. The export is an async tool, so its call can stay running across requests.

**Step 1: the opening request.** `tools` already lists the wait tool, which Claude calls when it wants to wait on running work. Introducing it later would alter `tools` and invalidate the prompt cache. Adding or editing that entry can also fail the prefix check that preserved thinking applies to earlier content.

**Step 2: a running result.** The application reports that the export is still in progress. This is fresh content at the end of the conversation, so the prefix check passes.

**Step 3: a JSON reply arrives.** The request uses structured outputs, and Claude ends its turn with JSON that matches the schema. The export hasn't finished, though. Claude can end a turn while a call is running, so the application consults its own list of running calls before showing anything as final. A schema field stating whether the work has finished is the other option.

**Step 4: Claude waits.** On a later turn Claude answers with a wait call. A wait longer than the cache's lifetime loses the cache, so the application resends the request that produced the wait call before expiry:

```python
keepalive = {**request_answered_with_wait_call, "max_tokens": 0}
```

Some requests can't use `max_tokens: 0`, so confirm that yours can.

**Step 5: the late result.** The finished export is appended as a late result, a result delivered after the conversation has moved on. It passes the prefix check too, and because it sits at the end of `messages`, it usually leaves cached content untouched.